**Q: Availability formula in the Claude for Manufacturing daily-production-report skill? And what goes in the denominator?**

Availability is the first of the three OEE components, and the skill's OEE reference gives it as:

```
Availability = run time / planned production time
```

The denominator, planned production time, is a configured definition held per site. It is not something Claude is meant to derive from the data. It consists of scheduled shift hours minus whatever that particular plant excludes, such as planned maintenance windows, breaks or scheduled changeovers. Since each plant chooses its own exclusions, two sites with the same shift hours can end up with different denominators.